**Knowing when a Bedrock memory store listing is finished**

A `null` cursor marks the last page when listing Claude memory stores on Amazon Bedrock, whereas a string that starts with `page_` points to the following page. That cursor is opaque and lives in the `next_page` field. The stores themselves arrive beside it as an array named `data`, whose element type is `BetaManagedAgentsBedrockMemoryStoreListItem`. Together these two fields make up the response of the beta List Memory Stores (Amazon Bedrock) endpoint.